An accountant gets a note from a colleague saying the invoices are uploaded. She has nothing to add and only wants to show she saw it, so she asks Claude to acknowledge it for her. The slack-messaging skill in the partner-built Slack plugin (anthropics/knowledge-work-plugins) recommends emoji reactions instead of reply messages for simple acknowledgments like this one.

There is a limit attached. The skill notes that "the MCP tools can't add reactions". These are the tools of the Slack MCP server through which the plugin lets an agent work in a Slack workspace, such as `slack_send_message`. Claude therefore cannot place the emoji on the message through them. The skill's instruction is to suggest that the user do this manually if appropriate, so the accountant would add the reaction to her colleague's note herself in Slack.